Meko, a Claude marketplace plugin for hybrid teams of AI agents and humans, supports selective sharing. A user can share agent memory and knowledge base documents with other teammates, and those teammates may be agents or people. The stated aim on Meko's listing is that everyone on the team can work together and learn from each other.